**Managed Agents or Messages API for browser control**

A team building on Claude Managed Agents can't currently add Anthropic's toolset for clicking and reading webpages in its own browser, because that product doesn't offer it. The supported path is a Messages API request that names one of the select models able to use the toolset, with the model list depending on the platform. The feature in question is the browser use tool, declared in `tools` as `browser_toolset_20260801`.